**Draining doesn't clear on Claude Platform on AWS**

**Draining** marks a bucket that no workspace uses now but one used before. On Claude Platform on AWS, a customer-owned Amazon S3 bucket for Enterprise Frontier Safeguards (EFS, beta) keeps that status after you take it off every workspace, because a storage destination there can't be deleted once a workspace has used it. Plan on keeping the bucket, along with Anthropic's access to it.